# How Claude Code 2.1.334 Changed Session Handling in VS Code

Claude Code is Anthropic's agentic coding tool, and it runs in a terminal or inside an IDE such as VS Code. Version 2.1.334 adjusted four behaviors in VS Code that concern how sessions are named, organized, given context and laid out on screen.

The first is vocabulary. The panel had used "conversation" and "chat" in its menus, dialogs and notices; from 2.1.334 it says "session" in those places. The command called "New Conversation" became "New Session", so anyone looking for the old command name needs the new one.

The second is capacity. Sessions can be grouped, and the number of grouped sessions was capped at 1,000 per project. The release raised that cap tenfold, to 10,000 per project. A limit remains, and a new notice appears when adding to a group would go over it.

The third concerns the file that is open in the editor. Right after VS Code started or reloaded, the path of that file used to go with a message only after a click in the file. In 2.1.334 the path goes with the next message without that click. The setting `claudeCode.attachOpenFile` turns this behavior off.

The fourth is the placement of diffs, the views that show what changed in a file. A diff could hide the request, so 2.1.334 opens diffs beside the conversation under specific conditions: Claude is alone in a window of its own, that window is local, and it is 800 px or wider.